# Reference card: maintenance exclusions for the Agent Sandbox migration on GKE

A maintenance exclusion is the Google Kubernetes Engine (GKE) setting that holds automatic upgrades. It matters to self-hosted Claude Managed Agents because those upgrades replace the Agent Sandbox add-on's `v1alpha1` API with `v1beta1`. This card applies when the cluster's stored CRD versions, or any install of the sandbox chart, still show `v1alpha1`.

| Your GKE version | What GKE serves | Exclusion | Action |
| --- | --- | --- | --- |
| 1.35 | `v1alpha1` | `no_minor_upgrades` | Hold, then move |
| 1.36 patch before 1.36.3-gke.1767000 | `v1alpha1` | `no_upgrades` | Hold, then move |
| 1.36 patch from 1.36.3-gke.1767000 | Both APIs | `no_minor_upgrades` | Hold and move immediately |
| 1.37 before 1.37.2-gke.1325000 | Both APIs | `no_upgrades` | Hold and move immediately |
| 1.37.2-gke.1325000 or later | `v1alpha1` is removed | See the last note | Recover the cluster |

**Notes**

- Two version numbers divide the table. At 1.36.3-gke.1767000 GKE starts serving both APIs, and at 1.37.2-gke.1325000 it drops `v1alpha1`.
- Within 1.36, the patch level decides the exclusion type, so read the full version string and not only the minor version.
- GKE limits the length of a `no_upgrades` exclusion. Whichever type you configure, finish the move before it ends.
- Having both APIs available doesn't make waiting safe. Sandboxes that haven't moved can break on those versions, which is why the move is immediate there.
- In the last row, the first task is different. Without the move, no sandbox starts on 1.37.2-gke.1325000 or later, yet the move isn't where you begin. Follow the cluster recovery procedure.